Cash from Operations, in the cash flow statement template of Step 5 in Task 2 of Anthropic's initiating-coverage skill (financial-services repository), starts from net income. Three adjustments follow: depreciation & amortization, stock-based compensation and other non-cash items. The template then lists changes in working capital, abbreviated WC, in four rows: accounts receivable, inventory, accounts payable and other working capital. The Cash from Operations line comes after these rows.